**Permissions for a job that cleans up stale memories**

A cleanup job that removes outdated memories one at a time calls `DELETE /v1/memory_stores/{memory_store_id}/memories/{memory_id}`. Despite the HTTP verb, Claude Models on Google Cloud (Anthropic managed) does not check `memoryStores.delete` for that call, since that permission governs deleting a whole store. The job needs the permission that also covers writing new memories, editing existing ones, updating the store, and redacting a memory version through the `/memory_versions/{memory_version_id}/redact` route. It is `memoryStores.update`, found in `roles/claude.user` and `roles/claude.admin`.